**When `mask` falls back to `deny` in `sandbox.credentials.files`**

Claude Code's `mask` mode gives sandboxed commands a placeholder copy of a credential file on Linux and WSL2, but it doesn't work for every path. A `mask` entry falls back to `deny`, which blocks reads, for paths such as a glob, a file over 8 MiB, or a non-UTF-8 file. List each credential file individually for that reason. Mask fields such as `extract` and `injectHosts` are accepted on a `deny` entry, where Claude Code ignores them.